Across spot, perpetual swaps, futures, options and tokenized stocks, Claude can retrieve OKX market data through a read-only connector. The available data includes 70+ technical indicators, along with funding rates, open interest, mark/index prices, candlesticks, order books and real-time prices. The Claude marketplace plugin that supplies this is OKX-Global-ATK-Simple.